Marketing at a headphone brand sends its developer two notes about the Claude support chatbot. First, it suggested a rival's earbuds when asked about running gear. Second, its relaxed, music-lover voice turned stiff and formal partway through a long Bluetooth troubleshooting chat.

Each note has its own guardrail among those Anthropic recommends for customer service chatbots. For the first, the fit is a competitor mention filter, implemented so that responses do not mention any competitor's products or services and brand focus is maintained.

For the second, the fit is increasing output consistency, which means preventing Claude from changing style or going out of character, even during long, complex interactions. Claude can be instructed to consistently represent a brand's tone and values, so the developer spells out the headphone brand's voice and then checks it against lengthy conversations like the troubleshooting one.